`egress.mode: gateway` lets sandboxes in self-hosted Claude Managed Agents on Kubernetes reach the hosts that you list, through the egress gateway. List only the hosts that commands need, because sandbox code can send data to any listed host that accepts uploads, such as a Git host. Leave `api.anthropic.com` off the list. These sandboxes don't need it, and code that brings a Developer API key of its own can send data out through it.